**I'm new to Etsy and think I priced things too low. I assume the Sale & Profit Check plugin only handles discounts, so it can't help with raising prices?**

It can help. Sale & Profit Check for Etsy, a plugin in the Claude marketplace, has a skill named `price-change-check` that covers price moves in both directions. It checks what raising or lowering an Etsy price does to profit per sale, and it works out how many fewer sales would still earn you the same amount. The skill is meant for exactly your situation, when a seller asks whether to raise prices or what a price increase brings.